**`PreToolUse` with exit 2 and valid JSON in Claude Code**

`PreToolUse` is the Claude Code hook event that fires before a tool call. When a hook on this event exits 2 and also prints a JSON object that passes schema validation, the run is a blocking error. Claude Code still reads the JSON fields, but they can't lift the block: the tool call stays blocked even when the output returns `"allow"` or sets `continue: false`. Other events have their own handling of exit code 2 alongside JSON.